After listing two approved hosts for Claude Code's sandbox, a DevOps lead named Ana watched a colleague approve a connection to a third host with one confirmation. The list was behaving as designed: on its own, `sandbox.network.allowedDomains` merely skips the approval prompt for the hosts it names. An engineer can still approve a different host, or add one in their own settings.

To turn the list into a hard boundary, Ana sets `allowManagedDomainsOnly` in managed settings, the policy deployed through MDM or the admin console:

```json
{
  "sandbox": {
    "enabled": true,
    "network": {
      "allowedDomains": ["git.internal.example.com", "registry.npmjs.org"],
      "allowManagedDomainsOnly": true
    }
  }
}
```

Now only the managed list counts. A sandboxed shell command that tries any other host is refused, and no prompt appears for the engineer to approve.